A tool runner used with message threads (beta) in the Anthropic Python SDK sends tool results without the arguments of an earlier call. Credentials and MCP servers therefore belong on the thread or the runner, not on an individual call, whenever you use a tool runner or might resume by hand. For `thread.tool_runner()` specifically, the MCP servers go on the thread, and its request options have to be passed again on every call to it.